`tfcompat`, which compares providers built from checkouts OLD and NEW of anthropics/terraform-provider-anthropic, misses several kinds of rule. It cannot detect a value rule whose limit OLD never states in an error (regular expressions, silent custom checks, semantic equality), a length limit added to an attribute whose description lists its values, or a rule between two fields that OLD never allows together. Plan-time rules escape it when they depend on a value other than the first two tried, on two fields being present together, or on one field changing alone. At create, only the first value is planned.